**How does campaign mode work in the Zoom Contact Center Android SDK, and is there anything to watch for when moving between channels?**

Campaign mode picks the channel from campaign data, as described by the Contact Center Android SDK lifecycle guide in the partner-built Zoom plugin in Anthropic's knowledge-work-plugins repository. The app requests campaigns with the campaign API key, selects a channel from the campaign metadata, and then reinitializes the service using a campaign-mode item. The item used to initialize a service is a `ZoomCCItem`, which accepts campaign fields when needed. The caution concerns switching: release or end any conflicting channel services before the switch. The guide's cleanup calls include `endChat`, `endVideo` and `releaseZoomCCService(key)`.